Two instructors at a cooking school want to put material online. One finished a recipe-scaling page last month and has it saved. The other has only a rough notion of a class summary report and nothing built yet. They wonder whether they need different routes to get their work published.

One plugin covers both cases. Spacefast, a plugin in the Claude marketplace, accepts work from either starting point, according to its listing: "Build it in your conversation, or bring something you already made, and publish it with Spacefast." The first instructor brings the finished page and publishes it. The second builds the report in the conversation with Claude and publishes it afterward. In both cases the last step is the same, which is publishing with Spacefast, and publishing requires connecting a Spacefast account.